**Meeting links and embedded meetings in the Zoom plugin for Claude**

The Zoom plugin for Claude is a partner-built plugin in Anthropic's knowledge-work-plugins GitHub repository, and it helps with planning, building and debugging Zoom integrations. One of its use-case guides is titled "Meeting Links vs Embedding (REST `join_url` vs Meeting SDK)". The guide calls its topic "a high-frequency confusion cluster" and quotes three requests that belong to it:

- "Generate Zoom Meeting URLs server-side"
- "Join meeting via API"
- "Can I use the `join_url` inside Meeting SDK?"

The title sets two things side by side. The first is `join_url`, the meeting link associated with Zoom's REST API. The second is the Zoom Meeting SDK, which is used to embed a meeting inside an application. The guide presents the choice between them as a decision and attaches conditions to each side.

For the meeting link there are two conditions. The developer is sending a user to the Zoom client or the Zoom web client, and the developer does not need embedded UI inside the application. In that situation, the guide says, `join_url` is the one to use.

The Meeting SDK has its own pair of conditions. According to the guide, it is the right choice when a meeting must be embedded inside the developer's app, or when the developer needs SDK-level control over the experience.

Read together, the conditions turn mostly on where the meeting appears. A link takes the user to one of Zoom's own clients, while the Meeting SDK places the meeting within the developer's application.